# An annotated SKILL.md for PDF reports

Below is a small Agent Skill, a `SKILL.md` file of instructions for Claude, followed by notes on its parts.

````markdown
---
name: processing-pdfs
description: Extracts text from PDF files and generates reports from it. Use when the user asks to read or report on a PDF.
---

## Extract PDF text

Use pdfplumber for text extraction:

```python
import pdfplumber

with pdfplumber.open("file.pdf") as pdf:
    text = pdf.pages[0].extract_text()
```

## Generate report

Use this template and customize as needed:

```python
def generate_report(data, format="markdown", include_charts=True):
    # Process data
    # Generate output in specified format
    # Optionally include visualizations
```
````

**`name`.** This required YAML frontmatter field may hold up to 64 characters, all of them lowercase letters, numbers or hyphens. It may not include XML tags or the reserved words `anthropic` and `claude`. The value `processing-pdfs` passes.

**`description`.** The other required field must be non-empty, is capped at 1,024 characters, and may not include XML tags. Here the first sentence says what the Skill does and the second says when to use it, the two things a description should cover.

**Extract PDF text.** This part costs approximately 50 tokens. A wordy alternative that explains what PDFs are, discusses libraries and describes pip installation costs approximately 150, about three times as much. The brief version assumes that Claude already knows about PDFs and how libraries work.

**Generate report.** This part uses medium freedom, which means pseudocode or a script with parameters. It is the right level when a preferred pattern exists, some variation is acceptable, or configuration affects behavior. The parameters `format` and `include_charts` are where that configuration enters.